Priya, an account executive at a logistics software vendor, has just inherited a large customer from a colleague who left. She knows the company's name and its website address and little else, and her manager wants a strategy for the account.

The `generate-account-plan` command fits this job. It belongs to the partner-built Common Room plugin in Anthropic's `anthropics/knowledge-work-plugins` GitHub repository, a plugin that connects Claude to Common Room's MCP server. The command's header states its purpose and its single input:

```
description: Generate a comprehensive strategic account plan
argument-hint: <company name or domain>
```

Either piece of information that Priya holds is enough. She supplies the company name or the domain as the argument, and the command's opening instruction becomes `Generate a comprehensive account plan for "$ARGUMENTS".` with her input in place of `$ARGUMENTS`.